Near the bottom of a Dockerfile for a spreadsheet-conversion agent is a line that switches to an unprivileged account. The developer has to add the worker's shell settings and isn't sure where they go.

In a custom sandbox image for self-hosted Claude Managed Agents workers, these lines go before any `USER` line:

```dockerfile
ENV histchars=
RUN printf '\nset disable-completion on\n' >> /etc/inputrc
ENV INPUTRC=/etc/inputrc TERMINFO=/etc/terminfo HISTFILE=/dev/null
RUN test -r /etc/terminfo/d/dumb
```

The empty `histchars` keeps `!` from acting as a history reference. The `INPUTRC` file turns off completion, which would consume tab characters, and `HISTFILE=/dev/null` avoids a history file. `TERMINFO` names the directory holding `d/dumb`, the terminal description that the worker's `bash` reads, and the last line stops the build if that file is missing.

`/etc/terminfo` is correct for Alpine with `bash` installed. Another base needs its own directory in both the `TERMINFO` setting and the `RUN test` line.